A screenshot saved on the developer's machine reaches Claude in two steps when using the TypeScript SDK. First the program reads the file and encodes it as base64 text. Then it places that text in an image block within the user message sent through `client.messages.create`. In ES modules `__dirname` is undefined, so a read relative to the working directory uses the bare relative path. The resulting block uses what the Claude API calls a base64 image source.

```typescript
import fs from "fs";

const imageData = fs.readFileSync("image.png").toString("base64");
```

```typescript
{
  type: "image",
  source: { type: "base64", media_type: "image/png", data: imageData },
}
```